**How to install the Microsoft 365 connector for Claude manually in Microsoft Entra ID**

Follow these steps if your Entra Global Administrator lacks a Claude account, or if the app install and permissions need troubleshooting. You will create two service principals, which are service-level identities that let the connector's two app registrations work with your organization's data and resources over the Microsoft Graph API.

**1. Add both service principals in Microsoft Graph Explorer.**

M365 MCP Client for Claude:

```
POST https://graph.microsoft.com/v1.0/servicePrincipals
{"appId":"08ad6f98-a4f8-4635-bb8d-f1a3044760f0"}
```

M365 MCP Server for Claude:

```
POST https://graph.microsoft.com/v1.0/servicePrincipals
{"appId":"07c030f6-5743-41b7-ba00-0a6e85f37c17"}
```

**2. Grant admin consent for each app.** Put your organization's tenant ID in place of `{your-tenant-id}` and open both URLs in a browser:

```
https://login.microsoftonline.com/{your-tenant-id}/adminconsent?client_id=08ad6f98-a4f8-4635-bb8d-f1a3044760f0
https://login.microsoftonline.com/{your-tenant-id}/adminconsent?client_id=07c030f6-5743-41b7-ba00-0a6e85f37c17
```

At each address you are asked to consent, on behalf of your organization, to the delegated permissions that the integration requires.

**3. Finish in Claude.** What remains depends on the plan.

- On Team and Enterprise, a Claude organization Owner goes to Organization settings > Connectors, clicks "+ Add," then "All available," finds Microsoft 365, and clicks "Add to your team." Members then connect individually.
- On Free, Pro, Max, and Ultra, there is no organization step. Users open Customize > Connectors, find Microsoft 365, click "Connect," and choose "Work or school account" if they're asked.